`anthropic.types.messages.batch_create_params` is the module of the Anthropic Python SDK that provides `Request`, the type for one entry of a Claude Message Batch. A `Request` takes a `custom_id` and a `params` value. The type used for `params`, `MessageCreateParamsNonStreaming`, comes from a different module, `anthropic.types.message_create_params`. Code that builds batch requests imports both.

```python
from anthropic.types.message_create_params import MessageCreateParamsNonStreaming
from anthropic.types.messages.batch_create_params import Request

entry = Request(
    custom_id="request-1",
    params=MessageCreateParamsNonStreaming(
        model="claude-opus-5-6",
        max_tokens=16000,
        messages=[{"role": "user", "content": "Summarize climate change impacts"}]
    )
)
```